At a university library, Hana maintains three nearly identical scripts, one for each local MCP server, and every fix has to be copied three times. She wants a single script that knows which server it is being run for.

Claude Desktop on 3P supports this. The `envHelper` script of a `stdio` entry in `managedMcpServers`, which prints environment variables as JSON, normally runs with `CLAUDE_CODE_MCP_SERVER_NAME` set to the entry's `name`. One script can therefore serve several servers.

```sh
#!/bin/sh
case "$CLAUDE_CODE_MCP_SERVER_NAME" in
  catalog) echo '{"DB":"catalog"}' ;;
  loans)   echo '{"DB":"loans"}' ;;
  rooms)   echo '{"DB":"rooms"}' ;;
  *)       exit 1 ;;
esac
```

Three rules apply to the variable. Hana puts it in double quotes, compares it with the names she expects, and does not pass it to another command.